How long should idle agent disks stick around? A developer of a home-renovation estimator has to pick a number. Homeowners sometimes take two weeks to answer the agent's question about materials, and the company's worst outage so far lasted three days.

In self-hosted Claude Managed Agents on Kubernetes, the number goes in `dispatcher.retentionDays` in `cma-values.yaml`. It is how many days a session's sandbox must be stopped before the dispatcher can delete that session's `/workspace` volume. Choose more days than the longest wait for a message plus the longest outage. Here that sum is 14 + 3 = 17, so 17 is too few and 20 clears it:

```yaml
dispatcher:
  retentionDays: 20
```

The cost of guessing low is lost work. After the deletion, the session's next sandbox starts without its `/workspace` files. Only new clones of the session's repositories appear there.